Kubernetes needs one identifier of the managed identity and Anthropic needs another when an AKS pod federates with the Claude API through Entra Workload Identity. Both belong to the user-assigned identity made by this command:

```bash
az identity create --resource-group <RESOURCE_GROUP> \
  --name claude-inference-identity --location <LOCATION>
```

For the service account annotation, and therefore the pod's `AZURE_CLIENT_ID` variable, query the identity's `clientId` with `az identity show`. For the `oid` claim that the Anthropic federation rule compares against, query `principalId`, also called the Object ID.